Security Reporting is one of the ways Claude enhances the platform of the cybersecurity company Stairwell. Claude transforms raw security data into accessible reports that help teams quickly understand and respond to threats. According to Anthropic's Stairwell case study, this capability has proven crucial in the company's work protecting presidential campaigns and critical infrastructure.